`pip install -U "anthropic[aws]"` installs the Python SDK with its beta client for Claude Platform on AWS, `AnthropicAWS`. The command can fail with a PEP 668 `externally-managed-environment` error on macOS with Homebrew Python and in other externally managed Python environments. Creating and activating a virtual environment before installing avoids the error.

```bash
python3 -m venv .venv && source .venv/bin/activate
pip install -U "anthropic[aws]"
```